`amount` and `period_to_date_spend` are the money fields in a row from List Effective Spend Limits (`GET /v1/organizations/spend_limits/effective`), a beta Claude API endpoint for Claude Enterprise organizations. Both are JSON strings in the minor unit of `currency`, which is cents for USD. An example daily row contains these values:

```json
{
  "amount": "50000",
  "currency": "USD",
  "period": "daily",
  "period_to_date_spend": "12050.5"
}
```

The limit here is 50000 cents. The spend figure ends in half a cent because metered usage is not rounded to whole cents.